**I left the sender out of our self-hosted Claude Managed Agents mail config, expecting it to fall back to some noreply address. Doesn't it?**

It doesn't. `mail.from` (`CMA_MAIL__FROM`), the address that the server's emails come from, is required and has no default. Since you've set other `mail` values, the missing sender keeps the server from starting: any `mail` setting apart from the password makes `mail.host`, `mail.from` and `mail.recipients` mandatory.

Supply a bare address. A display name isn't allowed, so a value like `Alerts <cma-server@example.com>` is out, and this is fine:

```yaml
mail:
  host: smtp.example.com
  from: cma-server@example.com
  recipients:
    - alerts@example.com
```